**Q: hiring-screener criteria: all equal, or are there levels?**

A: There are three tiers in the rubric (the list of job requirements) used by the hiring-screener skill in Anthropic's Small Business plugin, and the skill holds that the tier matters more than the wording. Must-have items disqualify a candidate when they are absent. Should-have items are the real differentiators: they are weighted and scored, and the ranking comes from them. Nice-to-have items carry a small positive weight and are never disqualifying, so a candidate who lacks one is not ruled out for it.